`user.message` and `user.interrupt` are two Claude Managed Agents events that have their own keys in the terminal view of `ant beta:sessions connect`, part of Anthropic's `ant` CLI. Pressing Enter submits whatever is typed as a `user.message`. Pressing Esc sends `user.interrupt`, which interrupts the running agent. Because Enter submits, a line break inside a message is entered with Alt+Enter or Ctrl+J instead.